**Q: Is `response.content[0]` the right place to find Claude's closing reply once my agent has no more tools to run?**

Search by block type instead of by position. When the agentic loop exits, meaning the Claude API response's `stop_reason` is no longer `"tool_use"`, the last response holds the natural-language answer for the user. Its `content` is an array of blocks, and the one you want has type `"text"`. Using the Anthropic Python SDK:

```python
final_text = next(block for block in response.content if block.type == "text")
print(final_text.text)
```

Note that `final_text` is the block object, and the string itself lives in its `text` attribute. Put these lines after the `while` loop, where `response` refers to the most recent result of `client.messages.create`.